"Focus on your unique advantages" is a best practice from the Cresta team, which built the agent builder Conductor on the Claude Agent SDK. In that work Cresta drew a hard line between two things. On one side was the expertise that only Cresta could bring: its conversation data and its understanding of customer experience. On the other was what it could take off the shelf from the Agent SDK. The team refused to build anything on the wrong side of that line.